**I heard the UKG Anywhere plugin for Claude is only a payroll lookup tool. Is that right?**

No, pay is one of four areas. UKG Anywhere for Claude includes four skills:

- UKG Directory (`ukg-directory-skill`) covers the employee directory, employment details, work location and org charts.
- Time Off & Accruals (`time-off-skill`) handles balances, time-off requests and accrual history.
- Employee Pay Statement (`employee-pay-statement-skill`) deals with pay statements, earnings, deductions and taxes.
- Search Documents (`search-documents-skill`) gives answers from your company's policies and published documents.

Together these bring HR and workforce data into Claude via the UKG MCP server.